A subtitle translation service runs bulk jobs, and a developer is writing a worker that checks on a job and then fetches its output. She has found the permission for looking up a job and is searching for a second one that allows the download.

No second permission is needed on Claude Platform on AWS. The IAM action `aws-external-anthropic:GetBatchInference` authorizes two routes:

- `GET /v1/messages/batches/{id}` returns the batch metadata.
- `GET /v1/messages/batches/{id}/results` downloads the batch results.

Granting that one action covers both steps of her worker. It also means that any principal (an IAM identity such as a role) given `GetBatchInference` just to read a batch can download the results too. The `Get*` wildcards in the managed policies `AnthropicReadOnlyAccess`, `AnthropicInferenceAccess` and `AnthropicLimitedAccess` include this action.